The build-connector skill's Zapier reference (`use-zapier.md`) in Anthropic's Small Business plugin has a rule for ambiguous lookups while a connection is being tested. When the business owner supplies partial or ambiguous information, for example a first name or a search term with several close matches, a lookup that returns a single result is not proof that the result is the right one. The reference tells Claude to enumerate the candidates and let the owner pick instead of guessing.